**`autoUpdate` in a managed marketplace entry**

`autoUpdate` is a field in the entry of a plugin marketplace in Claude Code's managed settings. Setting it to `false` turns off auto-update for that one marketplace:

```json
"autoUpdate": false
```

The field matters in Claude Desktop on third-party (3P) version 20.24353.0 or later, where auto-update is on by default for marketplaces added in Claude Code's managed settings. The default doesn't apply to a marketplace that is pinned to a commit, meaning that its `ref` is a full commit SHA.